"Building a SaaS App with Zoom OAuth Integration" is a use-case guide in the partner-built Zoom plugin, part of Anthropic's knowledge-work-plugins repository on GitHub. It describes a multi-tenant SaaS application that connects to Zoom through User OAuth, so that each user authorizes the app individually. The worked scenario is a meeting scheduling service. Users grant it access to their Zoom accounts, and it then creates meetings on their behalf, lists their meetings, stores tokens securely for each user, and deals with token expiration and refresh automatically.